"Which settings does the backup model actually run with?" The question comes up in code review at a company that generates product descriptions for an online hardware store. The author of the change has asked the Claude API to pass refused requests on to a second model and has assumed, without checking, that every setting carries over.

The feature in use is server-side fallback, which the `fallbacks` request field controls. Such a request is made of attempts, and the settings of each attempt resolve according to defined rules. The rules for the field also determine how it works with other features of the platform.

The reviewer asks for two checks before merging. First, the author should go through the request's settings and confirm how each resolves on every attempt. Second, she should list the other Claude Platform features that the request uses and confirm how `fallbacks` works with each one.